**Q: I'm splitting my Claude Code mod into several files. Is `require` okay, or could I lazy-load a file with `import()` inside a hook?**

Neither works. Every file in a mod has to be an ES module, using `import` and not `require`. Put `import` declarations at the top of the file:

```javascript
import { name } from './file.js'
```

A dynamic `import()` fails with `a dynamic import(); a hooks module imports its own files with an import declaration`. The hooks module in that message is the mod's entry file, whose functions Claude Code calls when events happen. Claude Code analyzes its source statically when loading the mod, and these rules let that analysis find every hook and call. Running `claude plugin validate` on the mod's directory performs the same analysis. Mods need Claude Code v2.1.287 or later.